An integration developer in a shared-services unit is writing a nightly job that gathers Claude figures for six bureaus. Each bureau is its own organization in Claude for Government, all within the same tenant, the level that groups organizations together. She asks whether a single credential could cover them all.

The answer is the tenant usage key, which Anthropic's changelog announced in beta on Dec 17, 2026. Tenant admins at eligible Claude for Government customers can create one such key, and it can read analytics across the organizations in their tenant. That reach matches her six bureaus. She asks the tenant admin to confirm that their unit is an eligible customer and, if it is, to create the key, since creating it falls to the tenant admin.